`IDENTITY_HEADER` and `IDENTITY_ENDPOINT` are the two environment variables that code on Azure App Service, Functions or Container Apps reads to get a Microsoft Entra token for Claude API federation. Once a managed identity is attached, the request is built like this:

```text
URL:          value of IDENTITY_ENDPOINT
Header:       X-IDENTITY-HEADER: value of IDENTITY_HEADER
API version:  api-version=2019-08-01
```

The Azure Instance Metadata Service (IMDS), which VMs use for this purpose, is not reachable on these three platforms.